**Do I need to write my own paging loop to get through all versions of a Claude Managed Agents agent? Java SDK.**

You don't. Ask for the version history with `client.beta().agents().versions().list(agent.id())`, then chain `.autoPager()` onto the result. What comes back works in an ordinary for-each loop that walks every version:

```java
var count = 0;
for (var version : client.beta().agents().versions().list(agent.id()).autoPager()) {
    System.out.println(version.version());
    count++;
}
System.out.println(count + " versions");
```

The only input is the agent's ID. This history exists because each update that changes an agent creates a new, immutable version. Like the other Managed Agents calls in the SDK, the listing sits in the beta namespace.